**One place for the MCP tunnel's user, capability and log settings**

Looking for where the containers of a Docker Compose MCP tunnel in Claude Enterprise get their user ID or log limits? The reference file doesn't repeat these per service. `user: "65532:65532"`, `read_only: true`, `no-new-privileges:true` under `security_opt`, `ALL` under `cap_drop`, and the logging options `max-size: "10m"` and `max-file: "3"` are written once. The services `setup`, `mcp-proxy` and `tunnel-client` all inherit them through the line below, which refers to the top-level block `x-hardening`.

```yaml
    <<: *hardening
```